facebook-post-editorial-brief is an Agent Skill in Facebook Posts Skills - Automations.app, a plugin available through the Claude marketplace. It starts from a business goal and, in the listing's description, turns that goal into a focused brief for an organic Facebook Page post. The brief has one reader outcome and measurable evidence. Use of the skill is confined to organic Page posts; it is not for Ads, Reels or publishing.